`model_request_failed_error` on every turn marks a session that you can get back after rolling self-hosted Claude Managed Agents back to 0.16.x or earlier. The session can continue after your next upgrade, and in the meantime you start a new session. The wording depends on the provider. On the Claude API the error says `The block is bound to a different conversation`, and on other providers it says `the model request failed with status 400`.